**Top-level `decision` in `Elicitation` and `ElicitationResult` hooks: version history**

The top-level `decision` field in a hook's JSON output, as in `"decision": "block"`, was ignored by Claude Code for `Elicitation` and `ElicitationResult` hooks from v2.1.105 until the fix in v2.1.284. `Elicitation` runs when an MCP server requests user input mid-task, and `ElicitationResult` runs after the user responds to such a request.